**Q: One hook for Read, Grep and Glob. Possible in the Python Agent SDK?**

Yes. Separate the tool names with pipes in a `HookMatcher`. The Claude Cookbook's scheduled repository reviewer registers its read-confinement callback this way in `ClaudeAgentOptions`:

```python
hooks={
    "PreToolUse": [
        HookMatcher(matcher="Read|Grep|Glob", hooks=[deny_reads_outside_repo(repo)])
    ]
},
```

`deny_reads_outside_repo(repo)` returns an async callback that sees every Read, Grep and Glob call. It denies any call whose path resolves outside the repository, plus any Glob pattern that starts with `/` or `~`, has a `..` segment, or contains `{`. A denial is returned in this shape:

```python
{
    "hookSpecificOutput": {
        "hookEventName": "PreToolUse",
        "permissionDecision": "deny",
        "permissionDecisionReason": reason,
    }
}
```

The hook matters because Claude Code applies Read permission rules to Grep and Glob only best-effort.